# Questions and answers: cost, speed and timing options for Claude Opus 5.5 users

**Our Claude Opus 5.5 responses need to arrive faster. Must we change models?**
Fast mode is available for this purpose. It delivers quicker output from Claude Opus 5.5 in exchange for premium pricing.

**Which current models have a lower base price?**
Claude Opus 5.5 costs $4 for input and $20 for output per million tokens. Claude Sonnet 5.6 is half that at $2 / $10, and its reliable knowledge runs to October 2026. Claude Haiku 5.5 starts from $0.10 / $0.50 with a June 2026 cutoff. Both default to `medium` for effort, the parameter that steers how much the model thinks.

**Which one costs more?**
Claude Fable 5.2 is priced at $8 / $40, defaults to `high` effort, and has a June 2026 cutoff. All three alternatives provide a 1M-token context window and 128K tokens of max output. Adaptive thinking, in which the model sets its own amount of thinking, is always on for Claude Fable 5.2 and Claude Sonnet 5.6, while Claude Haiku 5.5 is labeled only as adaptive.

**Does one prompt caching read rate cover every model?**
No, the rate is a model-specific share of the base input price:

- 2.5%: Claude Fable 5.2, Claude Fable 5.1, Claude Mythos 5.2, Claude Mythos 5.1
- 5%: Claude Opus 5.6, Claude Opus 5.5, Claude Sonnet 5.6, Claude Sonnet 5.5
- 10%: other models

As a result, Claude Fable 5.2 reads from cache at 2.5% of $8, or $0.20 per million tokens, the same as Claude Opus 5.5 despite double the input price.

**How soon could we be forced off Claude Opus 5.5?**
The legacy model will not be retired before September 22, 2027.